**Q: What did "autonomous loops" look like for Anthropic's designers, and did humans still check the output?**

Anthropic's July 24, 2025 article "How Anthropic teams use Claude Code" described members of the Product Design team feeding Figma design files to Claude Code. They then set up autonomous loops, in which Claude Code wrote the code for the new feature, ran tests and iterated continuously. People stayed involved at the end: the team gave Claude abstract problems, let it work on its own, and reviewed the solutions before final refinements. In one case, the team had Claude build Vim key bindings for itself with minimal human review.